**Why bother with several agents instead of one, according to Anthropic's 2026 coding trends report?**

Complexity is the reason the report gives. Anthropic's 2026 Agentic Coding Trends Report lists four areas that demand immediate attention from organizations planning their 2026 priorities, and mastering multi-agent coordination comes first on that list. The stated purpose is to handle complexity that single-agent systems cannot address. In other words, the report holds that some work is beyond what a system built on one agent can manage, and that organizations need to get good at coordinating multiple agents to take that work on.